**Self-hosted runner: breaking changes in Claude Code 2.1.352**

The self-hosted runner had two breaking changes in Claude Code 2.1.352. First, its log text changed, so alerts need updating: `may be severed` and `NOT reaching the child` are gone, and alerts should look for `WARNING` lines with `NOT delivered` or `never acked`. Second, `EnterWorktree`, with workspace trust, refuses a submodule or a repository that the session didn't start with. Use `cd` instead, or add this to the wrapper:

```
--add-dir <path>
```